**Q: What if none of the choices in an `AskUserQuestion` prompt fit? Must whoever writes the question remember a "something else" entry?**

No. The `AskUserQuestion` tool, which presents a decision as a question with concrete options, attaches a free-text option to the list automatically. A user who dislikes every listed choice can type an answer there. For that reason, the claude-api skill's `latency-optimize` workflow has Claude leave out its own "Other" entry and supply only two to four concrete options, recommendation first. A question about the cost limit, for example, lists just the candidate limits, and the free-text option arrives from the tool. This applies only where the tool is available; in headless runs it may be missing.